**HIPAA status as the trigger for a Claude Code mod**

A Claude Code session may know its organization's HIPAA status when it begins, or it may find out partway through. In both cases the trigger is the same: knowing that the organization is under HIPAA. As soon as the session has that knowledge, whether at launch or later on, a mod (a plugin whose behaviour lives in a hooks module) takes the front of the `prepend` tier. Its job is to hold mods' and settings hooks' calls to what administrators blocked or denied, and its name is `hipaa-default`.